The Claude Code gateway compatibility guide documents the requests Claude Code sends to an LLM gateway, the service that forwards those requests to a model provider. It covers the endpoints called, the headers and body fields to forward, and the features that break when they are stripped. Its audience is operators configuring a gateway product. The admin checklist "Roll out an LLM gateway for your organization" uses it as its technical reference. Anthropic's self-hosted Claude apps gateway additionally serves an endpoint reference of its own at `GET /protocol`.